Tenable Hexa AI is the agentic AI engine of the Tenable One Exposure Management Platform, meaning it is the part of that platform that runs AI agents. The product has a listing on Claude Marketplace, where it appears under the label "AI-powered Exposure Management | Powered by Claude". That label gives both its category, exposure management, and the model family it runs on, Claude.